**Sending the OAuth token exchange through an MCP tunnel**

A token endpoint beyond Claude's reach is the usual reason a Claude Enterprise connector stays unconnected even though the browser sign-in went fine. Add a tunnel route for the authorization server. An Owner then enters that route's tunnel hostname in the Tunnel OAuth configuration, under **Token endpoint** and any **Registration endpoint**. To check the result, watch the proxy's log while someone signs in: the token request should come in and get an answer from the authorization server. Tell members that they have to reconnect.